For dates in requests to follow the user's local time instead of UTC, Claude Desktop's local Microsoft 365 connector needs to know the time zone of the user's mailbox. The permissions requested by default don't include the scope for that setting. An administrator provides it by adding an optional read scope to the `scope` field of the connector's `managedMcpServers` entry, and the scope for this purpose is `MailboxSettings.Read`.